Claude can validate a claim that a researcher develops during a literature review. The researcher describes the pattern they noticed, and Claude tests whether it holds across the full set of papers, analyzes whether the trend is real or coincidental, and identifies exceptions or contradictions. An example follow-up prompt to Claude reads: "I want to say most recent studies focus on X while older ones focused on Y. Does this hold across these papers, or are there contradictions? Help me understand why or why not, and flag any papers that contradict this pattern."